**Finding Claude skills for DevExpress eXpressApp Framework work**

A developer building on the DevExpress eXpressApp Framework (XAF) with either EF Core or XPO may want Claude skills on reports, security, validation, or performance. Other XAF topics have skills too: appearance, filtering, editors, views, controllers, business logic, and the business model. The Claude marketplace packages skills for all of these subjects in one plugin, which is listed under the name Dx Xaf.